After a long weekend, Dmitri, a freelance game developer who works with the Abo Fles plugin, sits down with several questions. He has forgotten the point at which he stopped on Friday, he wonders how much his agents spent, and he wants to change a setting.

The Abo Fles Pane plugin addresses each of these. According to its listing in the Claude marketplace, it places a pane beside the chat that shows five things: what to do next, what is running, where the user left off, what every agent cost, and the user's part of the weekly limit. The listing adds that the pane provides an editor for every setting.

Going by that description, Dmitri can read his stopping point and per-agent costs in the pane and make his change in its editor. The pane is a companion that needs the Abo Fles plugin, which he has.